**`/compact` with instructions in Claude Code**

The `/compact` command in Claude Code replaces the conversation with a structured summary, and it accepts instructions that steer what the summary retains:

```
/compact focus on the auth bug fix
```

With instructions attached, the summary holds on to the material you name. Claude Code's automatic compaction pass, by contrast, has to guess what is important. A good moment for a focused `/compact` is just before you begin a long new task, ahead of the automatic pass.